# Review of a status report: "tunnel verified in both regions"

**The report.** "Our Claude Enterprise MCP tunnel runs on two clusters, both deployed with `kubectl apply`. All gateway pods show `2/2` under `READY`, the `relay authenticated` lines list our route names, and there's no `at capacity` line. Marking it verified."

**What the report got right.** Borrowing the Helm commands was correct: an install made with `kubectl apply`, Kustomize or Argo CD follows the Helm instructions wherever its tool has none, unless a step says otherwise. The three observations are also exactly what a passing connection check looks like on Helm.

**Why "verified" is premature.** A `relay authenticated` line in the `tunnel-client` log means that Anthropic accepted the connect token, and nothing more. Whether the connection is live now, and whether the domain and certificate are right, remains unproven.

**What to add.** Once the server has a connector, bring in a member of the organization. That person locates the connector in their claude.ai connector settings, signs in with **Connect**, and asks Claude to use one of its tools. Within 2 minutes, run this against each cluster:

```bash
kubectl -n mcp-tunnel logs -l app.kubernetes.io/component=gateway \
  -c mcp-proxy --prefix --tail=-1 --since=2m | grep "request completed"
```

The evidence to attach is a line with the connector's hostname in `request_host` and `200` or `202` in `status` at the time of the call.

**Both clusters count.** No procedure here names a single install to test, so one good line is not enough. Have the member repeat the call until the proxy log on each cluster has a new line.

These checks hold for a research preview tunnel only from release 3.0.0.